Before Zoom's `/token` endpoint hands an access token to a client in this flow, it hashes the `code_verifier` it has just received and checks that SHA256(verifier) equals a challenge sent earlier. That challenge, `code_challenge = SHA256(verifier)`, was computed by the client from a random verifier and passed to `/authorize`, which led to an authorization code. The zoom-oauth skill of the Zoom plugin in anthropics/knowledge-work-plugins describes this sequence as PKCE, Proof Key for Code Exchange.